**Every score needs a citation**

Each score in a trade study from the claude-for-manufacturing plugin has to cite where it came from, so a property with no stated origin cannot be scored. When a design variant's row lacks that origin, `trade-study-report` blocks the row. Of all the situations listed in the variant manifest contract's table of missing behavior, only this one results in a block. The field whose absence causes it is `source_ref`, which in the contract's sample data holds `"design-space-explore/2026-09-08/TS-2026-014"`.